Daniel has inherited a Claude Code plugin from a colleague and is cutting his first release. He isn't sure which version number would end up in the git tag, and he wants to look before anything changes in the repository.

Adding `--dry-run` to `claude plugin tag` prints what would be tagged without creating the tag. For a plugin in a marketplace checkout:

```bash
claude plugin tag plugins/formatter --dry-run
```

Claude Code prints a plan with five parts:

* The plugin name
* The version and which file it came from
* The matching marketplace entry, when there is one
* The tag name
* The `git tag` and `git push` commands it would run

Once the plan looks right, Daniel runs the same command without `--dry-run` to create the annotated tag, which is named `<name>--v<version>`.